# Design note: handoffs, restarts and cleanup in cma-dispatcher

`cma-dispatcher` runs once per Claude Managed Agents (CMA) environment per Kubernetes namespace. A handoff is the step in which a session's sandbox pod collects its work item's secret payload, which embeds the session-scoped token.

**Ack after collection.** A work item is acked only after its pod has collected it. `-handoff-wait` (default `120s`) is the time a session gets to reach a running pod that does so, and the queue's reclaim window is twice that value. `-max-concurrent-handoffs` limits how many sessions are provisioned at once. Its default, `0`, means the warm pool's replica count, or 8 when reading it fails.

**Recovery at startup.** Before polling, `serve` lists every SandboxClaim carrying the label `anthropic.com/session-id` and deletes those whose session the API reports terminated or missing. Each remaining claim is picked up where the previous process left it. Only the pod that received the claim's last recorded handoff can be running the session's work, which yields three cases:

- That pod's worker has exited since: the sandbox is suspended.
- That pod's worker is still running: the pod is watched.
- Anything else is watched as awaiting the session's next pod. This covers a pod that is gone, a pod that has not started its worker, a different pod, and a claim with no recorded handoff.

Recovery happens once per process. Reads are therefore retried and a failed suspend keeps the watch, because a session dropped at this point would stay unwatched until the process ends.

**Steady state.** Sandboxes are checked against the API every `-sweep-interval` (`5m`), and one CMA API request fails after `-api-request-timeout` (`30s`). Deleting suspended sandboxes for idleness is off by default (`-retention-days` is `0`). A positive value deletes those idle longer than that many days.